Rosa runs the online shop for a small ceramics studio, and her product photos and glaze-demo clips are stored with Cloudinary. She already works in Claude most days and wonders whether she can reach that media from there instead of switching between tools. The Claude marketplace has a listing for this at claude.com/marketplace/plugins/cloudinary-connector. The entry is titled Cloudinary, and its tagline reads "Manage, transform and deliver your images & videos," which covers both kinds of file Rosa keeps. To get started, she opens that listing and uses its "Add to Claude" link, which opens in a new tab.